Deciding when to query a CRM, what matters in the results, how the output should be formatted and which edge cases call for different handling is domain knowledge and workflow logic. Anthropic calls this expertise and assigns it to skills. Reaching the tools and data in the first place, whether in GitHub, Salesforce, Notion or internal APIs, takes secure, standardized access. Anthropic's article "Extending Claude's capabilities with skills and MCP servers" (December 19, 2025) calls that connectivity and assigns it to Model Context Protocol (MCP) servers.